**Q: I assumed a new agent on Claude Managed Agents starts with nothing and I opt in to each tool. Is that right?**

No, it works the other way around. In Claude Managed Agents (beta), the agent toolset, `agent_toolset_20260401`, switches on all eight built-in tools unless you say otherwise. To get opt-in behavior, set `default_config.enabled` to `false`, then name each tool the agent actually needs in `configs`. The field is `defaultConfig.enabled` in the Java and PHP SDKs and `DefaultConfig.Enabled` in the C# and Go SDKs. This Python entry leaves the agent with only `read` and `grep`:

```python
tools = [
    {
        "type": "agent_toolset_20260401",
        "default_config": {"enabled": False},
        "configs": [
            {"name": "read", "enabled": True},
            {"name": "grep", "enabled": True},
        ],
    },
]
```